**Install steps for an open-source subtitle tool**

The maintainer of an open-source subtitle translator keeps getting the same issue: users reach Claude through different cloud providers and ask what to install. She wants one accurate list for her setup instructions.

The Anthropic TypeScript SDK has a separate package per platform, each added with `npm install`:

- **Amazon Bedrock:** `@anthropic-ai/bedrock-sdk` provides `AnthropicBedrockMantle` for the `bedrock-mantle` endpoint and `AnthropicBedrock` for `bedrock-runtime`.
- **Claude Platform on AWS:** `@anthropic-ai/aws-sdk` provides `AnthropicAws`, available in beta.
- **Claude Models on Google Cloud (Google managed):** `@anthropic-ai/vertex-sdk` provides `AnthropicVertex`.
- **Claude Models on Google Cloud (Anthropic managed):** `@anthropic-ai/google-cloud-sdk` provides `AnthropicGoogleCloud`, in beta.
- **Microsoft Foundry:** `@anthropic-ai/foundry-sdk` provides `AnthropicFoundry`.

Her instructions should ask users to name the offering, since Amazon and Google each appear twice. A Foundry user, for example, runs:

```bash
npm install @anthropic-ai/foundry-sdk
```